**An "Unknown command" reply when scheduling cloud work in Claude Code**

Seeing `Unknown command: /schedule`, or a message saying why the command is unavailable, means that one of the command's requirements hasn't been met. A common cause is how the session is authenticated. Access through Microsoft Foundry, Amazon Bedrock, Google Cloud's Agent Platform or a similar cloud provider doesn't qualify, and neither does a Console API key, an Anthropic profile, or a federation credential. Only a claude.ai subscription login enables `/schedule`, the Claude Code CLI command for cloud scheduled tasks (research preview).